**Argument order check for `resources.update` in the Python SDK (Claude Managed Agents). Session ID first, like in `resources.list`?**

No, the two calls differ. `client.beta.sessions.resources.list()` takes the session ID positionally. `client.beta.sessions.resources.update()` takes the repository's resource ID in that position, and the session ID moves to the `session_id` keyword:

```python
repo_resource_id = client.beta.sessions.resources.list(session.id).data[0].id

client.beta.sessions.resources.update(
    repo_resource_id,
    session_id=session.id,
    authorization_token="ghp_your_new_github_token",
)
```

This call rotates the GitHub token of a repository that is already mounted, so you keep the same Claude Managed Agents session instead of creating a new one. The feature is in beta. For the replacement, use a fine-grained personal access token with the minimum permissions required, and avoid tokens with broad access to your GitHub account.